**Q: We have no production traces. How does single-agent-loop-kit decide which subagent to tackle first?**

The Worklist in the plan, a set of checkboxes, always runs in three groups: merges first (combining two subagents), then folds (turning a subagent into a skill or tools in the main agent), then as-tool changes (the subagent keeps its context and is called like a tool). Within each group, Anthropic's single-agent-loop-kit normally puts the highest-traffic items first. When there is no traffic data, as in your case, each group is ordered lowest risk first instead. Low risk here means the fewest tools that change something and the best eval coverage. Claude writes this order into `single-loop/PLAN.md` during the audit step.